The owner of a small bicycle repair shop wants a website but worries about two things. He can't write polished copy or arrange hosting, and he doesn't want a half-finished draft to appear in public before he has read it.

The Sitelas plugin, listed in the Claude marketplace, addresses both concerns according to its listing. The user describes a site, and Sitelas designs it, writes it and hosts it. Publishing is conditional: the listing says Sitelas "designs, writes, hosts and publishes it on your approval."

In practice, the shop owner's part has two steps. First he describes the site in the conversation, for example a page for tune-ups, flat repairs and opening hours. Sitelas handles the design, the text and the hosting. Second, he gives his approval, and on that approval Sitelas publishes the site.